The GitHub prompting tutorial, `anthropics/prompt-eng-interactive-tutorial`, is Anthropic's interactive, example-filled tutorial on prompt engineering fundamentals. It was written for Claude 3 models. Where its advice differs from the "Prompting best practices" page in the Claude documentation, developers should follow "Prompting best practices," which is the living reference for Claude prompting techniques.